**Q: Beyond single-stock news, what market backdrop does the morning-note skill in anthropics/financial-services gather?**

That falls under Market Context, one of the three categories in the skill's first step, Overnight Developments. The morning-note skill, part of Anthropic's earnings-reviewer agent plugin, directs Claude to check four things there. These are overnight futures and pre-market moves, sector ETF (exchange-traded fund) performance, relevant commodity or currency moves, and the key economic data releases scheduled for the day. The other two categories in that step are Earnings & Guidance and News & Events, which handle company results and headlines such as M&A or management changes.